**Q: Healthcare companies use Claude Tag, so I assume it falls under Anthropic's BAA. Correct?**

No. As of Anthropic's September 14, 2026 article "How healthcare organizations use Claude Tag," Claude Tag (beta), which brings Claude into Slack as a teammate, was not yet covered by Anthropic's Business Associate Agreement (BAA). Several healthcare organizations were using it anyway, but within a limit: they ran it in channels and with connectors that never touch protected health information (PHI). Insight Health, for example, ran Claude Tag in its PHI-free engineering and support channels. Healthcare use of the product at that date reflected keeping it away from PHI, not BAA coverage.